**Q: Am I reading the Zoom plugin's Android design right that information also comes back out of the Video SDK toward my screens? I had pictured only calls going in.**

You are reading it correctly. The Android architecture concept in the Video SDK skill of the partner-built Zoom plugin, found in Anthropic's knowledge-work-plugins repository, shows traffic in both directions. Calls go from the Android UI layer to the Session ViewModel/Controller and from there to the Zoom Video SDK. The SDK then emits participant and media events, and those events flow back to the Android UI layer. The result is a loop: the UI calls the controller, the controller calls the SDK, the SDK produces events, and the events arrive at the UI.